The source type `"scim"` marks an RBAC Group that an identity provider provisioned. For these groups the Claude API cannot modify membership at all. As a result, the Remove RBAC Group Member endpoint, `DELETE /v1/organizations/rbac_groups/{rbac_group_id}/members/{user_id}`, cannot be used to take a User out of a `"scim"` group. That endpoint is part of the RBAC Groups API, which is available only to Claude Enterprise organizations.